**Worked example: hosting a workshop in Zoom Meeting SDK Web Client View**

Client View is the full-page option of the Zoom Meeting SDK for Web, and its methods are called on the `ZoomMtg` object. This example follows a host through a workshop, using calls listed in the zoom-meeting-sdk-web skill of the partner-built Zoom plugin in Anthropic's knowledge-work-plugins repository.

At the start, the host sets a virtual background, mutes the room and greets the attendees. A `userId` of 0 sends the chat message to everyone.

```javascript
ZoomMtg.setVirtualBackground({ imageUrl: '...' });
ZoomMtg.muteAll({ muteAll: true });
ZoomMtg.sendChat({ message: 'Hello!', userId: 0 }); // 0 = everyone
```

When one attendee needs muting later, the host targets that person with `ZoomMtg.mute({ userId, mute: true })`.

Group work uses three breakout room calls, which create the rooms, open them and close them:

```javascript
ZoomMtg.createBreakoutRoom({ rooms: [...] });
ZoomMtg.openBreakoutRooms({});
ZoomMtg.closeBreakoutRooms({});
```

During the session, four host controls are available:

```javascript
ZoomMtg.makeHost({ userId });
ZoomMtg.makeCoHost({ oderId });
ZoomMtg.expel({ userId });  // Remove participant
ZoomMtg.putOnHold({ oderId, bHold: true });
```

The skill spells the identifier `oderId` in its `makeCoHost` and `putOnHold` lines, while the other two lines use `userId`. To hold an attendee, the host passes `bHold: true` to `putOnHold`, and to remove one from the meeting, the host calls `expel`.

The workshop can finish in two ways. Calling `ZoomMtg.leaveMeeting({})` takes the user out of the meeting, and calling `ZoomMtg.endMeeting({})` ends the meeting. Both take an empty options object in the skill's listing.